**Q: Where does the news in the MT Newswires plugin come from, and who relies on it?**

It comes from MT Newswires' own global newsroom, which is the origin of the financial news served by the company's MCP server. As for who relies on it, MT Newswires says in its Claude marketplace listing that the newsroom is "trusted by leading banks, brokerages, and data providers".

That sentence names three categories of organization: banks, brokerages and data providers. It is a statement that MT Newswires makes about its own newsroom, and it fits the company's tagline on the same listing, where it calls itself a trusted real-time global financial news provider.